**Q: I added `WebFetch(domain:example.com)` to my allow list, and the fetch still fails. Shouldn't an allow rule be the last word?**

An allow rule approves the fetch, but another check remains. In Claude Code, a URL requested by WebFetch, the tool that looks things up on web pages, also has to pass the WebFetch domain safety check. That check applies to domains you've allowed too, so a correct permission rule can still end in a failed fetch.

You can turn the check off with `skipWebFetchPreflight`. Unless you do, the URL has to pass it. If the failure happens in a cloud session and Claude says the network blocks the domain, the cause is different: add the domain to the cloud environment's network access.